**Preserving an MCP tunnel's existing CA when setup runs again**

A certificate authority (CA) already added to a Claude Enterprise MCP tunnel is kept by setup, which is why the storage that can contain it must not be deleted before a rerun. On Docker Compose, that storage is `data/`. On Helm and Argo CD, it is the Secret named `mcp-tunnel`, or the install's own name if it has a different one. The rerun instructions require release 3.0.0 or later for a research preview tunnel.